**I was going to put a version number in my MCP server's name so people can tell releases apart. That's fine, right?**

Anthropic's mcp-builder skill advises against it. Its best practices reference, kept in the anthropics/skills repository on GitHub, says an MCP server's name should carry no version numbers. The same guidance sets three other qualities for the name: it should be general, it should describe the service being integrated, and it should be easy to infer from the task description. A Python server for Jira, for example, would simply be called `jira_mcp`, with no version attached.